**Entity descriptions in the knowledge graph extraction prompt**

The `description` field in the Claude Cookbook guide "Knowledge graph construction with Claude" holds one sentence about each extracted entity, grounded in the document it came from. The extraction prompt requests it with this line:

```text
- For each entity, write a one-sentence description grounded in this document. These descriptions are used later to disambiguate entities with similar names.
```

Its purpose lies in the later entity resolution stage, which decides which names belong together.